Kwame builds a shift-swap panel for a restaurant group. It must open in the same light or dark look as the chat around it, and it must follow along if a manager switches the look while the panel is open.

For an MCP-app widget like his, the `build-mcp-app` skill in Anthropic's `mcp-server-dev` plugin uses one handler for both cases, where `app` is the widget's `App` instance:

```js
const { App, applyHostStyleVariables } = globalThis.ExtApps;

function applyHostContext(ctx) {
  document.documentElement.classList.toggle("dark", ctx?.theme === "dark");
  if (ctx?.styles?.variables) applyHostStyleVariables(ctx.styles.variables);
}
app.onhostcontextchanged = applyHostContext;
await app.connect();
applyHostContext(app.getHostContext());
```

`applyHostContext` toggles a `dark` class on the root element when the theme is `"dark"`, and applies the host's style tokens when they are present. It is assigned to `app.onhostcontextchanged` before `await app.connect()`, which covers later changes. After connecting, it is called once with `app.getHostContext()` to set the starting look.